**Q: I assume a question needing two tools takes Claude a few rounds of back and forth before it answers. Is there an example of how many it really took?**

It can take just one follow-up. In the recorded run of the Claude Cookbook notebook "Encouraging parallel tool calls with a batch tool" (March 5, 2025), `claude-sonnet-5-5` was asked "What's the weather and time in San Francisco?" through the Anthropic Python SDK. It called `get_weather` and `get_time` in the same turn, directly, although a `batch_tool` wrapper was available. Once both results were returned together in one user message, it answered in a single follow-up: "In San Francisco, CA, it's 12:32 PM, and the weather is sunny and 72°F." Those values came from placeholder functions with fixed output. On other prompts or models, calls may arrive one at a time, which costs an extra round trip per call.